**The smallest Claude Code plugin manifest**

A single field is enough to satisfy the required part of a Claude Code plugin manifest. Its value identifies the plugin, so no other installed plugin may have the same one. Spaces and special characters are not allowed, and the format is lowercase words separated by hyphens (kebab-case). Values such as `test-runner`, `api-docs` and `code-review-assistant` meet these conditions and are the examples given in the `plugin-structure` skill of the plugin-dev plugin. The field is `name`, written in `.claude-plugin/plugin.json`:

```json
{
  "name": "test-runner"
}
```